# Worked example: one developer, two teams, one spend cap in Claude apps gateway

Priya works for the platform team and the data team. Her company runs Claude apps gateway on AWS with Amazon Bedrock, and each team has a gateway model id mapped to its own application inference profile, which is how AWS billing separates team spend.

**Before the pair group.** Priya is in the identity provider groups `team-platform` and `team-data`, and the platform policy is listed first in `gateway.yaml`. Her attempt to start Claude Code on the data id fails with `is not in your role's availableModels allowlist`. The message cites Claude Code's default model, not `data-claude-opus-4-8`.

**After the pair group.** An administrator adds her to `team-platform-and-data`, whose policy comes first and allows both ids. Once she signs in again with `/login`, the `--model` flag decides who pays:

```bash
claude --model platform-claude-opus-4-8   # platform work
claude --model data-claude-opus-4-8       # data work
```

**The cap.** AWS billing now shows her spend under two team tags, but the gateway's own spend limits don't split it. For each period she has a single running total and a single cap, regardless of the id a session used. Suppose the data team's group cap is lower than the platform team's. By default the lowest of her groups' caps applies, so her platform sessions count toward the data team's smaller number too, and reaching it stops her work for both teams. Switching ids doesn't start a fresh total.

**The remedy.** The administrator sets a per-user cap for Priya, so that the data team's lower cap no longer stops her platform work.